**What an Anthropic Java SDK client carries with it**

A client in the Anthropic Java SDK, the object through which Java code calls the Claude API, holds resources of its own: a connection pool and thread pools. Those pools work more efficiently when many requests draw on them together. For that reason, create no more than one client in an application and pass that instance to whatever code sends requests.

```java
AnthropicClient client = AnthropicOkHttpClient.fromEnv();
```

Each further client built this way would come with another connection pool and more thread pools.